A freelancer building a résumé-polishing tool signed up for the Claude Console as an individual. He wants his deploy script to fetch his request and token ceilings, but he can't create the administrative key that the script needs.

Fetching those ceilings is the job of the Rate Limits API, which belongs to the Admin API. An individual Claude Console account can't create an Admin API key. It must first set up an organization on the Organization settings page of the Claude Console, at `platform.claude.com/settings/organization`.

Two of his clients are in different positions. One has a company Claude Console organization and can use the Admin API with that organization. The other has an organization on the claude.ai Team plan, where the Admin API isn't available, so that organization can't call the Rate Limits API.